`GetAnnotationController()` is the `IMeetingService` getter for annotations, meaning drawing on shared content, in the Zoom Meeting SDK. The Zoom plugin's singleton-hierarchy guide in Anthropic's knowledge-work-plugins repository classes annotations as a Windows-only feature. For annotations in Custom UI, the path continues one step further, so the full route is `IMeetingService` → `GetAnnotationController()` → `GetCustomizedAnnotationController()`.